**Is there anything in Anthropic's legal plugins that watches employee leave deadlines?**

Yes. The Employment Counsel plugin (`employment-legal`) in Anthropic's GitHub repository anthropics/claude-for-legal includes a skill called `leave-tracker`. It checks all open employee leaves that have hard legal deadlines and surfaces only the ones that require a decision or an action. You run it with this command:

```
/employment-legal:leave-tracker
```

The plugin as a whole is built for in-house employment law workflows. Its README states that every output is a draft for attorney review and is not a legal conclusion, so a lawyer still reviews, verifies and decides on whatever the skill raises.